A tabletop miniatures shop has a Python back-office script that writes product blurbs with Claude. The owner wants to read each blurb as it forms, and the developer has begun sketching a parser for raw streamed events.

The Anthropic Python SDK makes the parser unnecessary for plain text. `client.messages.stream(...)` is opened in a `with` block, and the resulting object's `text_stream` iterator yields the pieces of text:

```python
import anthropic

client = anthropic.Anthropic()

with client.messages.stream(
    max_tokens=1024,
    messages=[{"role": "user", "content": "Write a blurb for a painted dragon miniature."}],
    model="claude-opus-5-6",
) as stream:
    for text in stream.text_stream:
        print(text, end="", flush=True)
```

The call takes the usual `model`, `max_tokens` and `messages` arguments. In the `print` call, `end=""` stops a line break from following each piece, and `flush=True` puts each piece on the screen right away.